**"Always allow" prefixes for compound commands**

"Always allow" prefix suggestions in Claude Code were improved in version 2.1.59 for compound bash commands, meaning several commands chained together. The changelog's example is:

```bash
cd /tmp && git fetch && git push
```

Instead of treating the whole command as one, Claude Code computes smarter per-subcommand prefixes for its suggestions.